Two days before an investment committee meeting, a portfolio manager still needs a spreadsheet model and a slide deck, and he doubts that software can produce finished files rather than paragraphs of text. He wants to see it done before he believes it. The on-demand webinar that Anthropic held with British Columbia Investment Management Corporation (BCI) on Claude's Financial Analysis Solution addresses that doubt directly. One part of its agenda, called "Remote terminal mastery," consisted of live demonstrations of the product's remote terminal capabilities. In those demonstrations the terminal was used to generate comprehensive Excel models, presentations and expanded analytical outputs. The manager can watch the recording, titled "Transforming Financial Analysis at scale: How BCI leverages Claude's Financial Analysis solution," and judge the generated files against the ones his team builds by hand.